**Our tool definitions come to about 4K tokens in one service and 30K in another. Same treatment for both?**

No. Tool search with `defer_loading` is the Claude API cost lever for applications that carry many tool schemas or heavy ones, and the dividing line sits at roughly 10K tokens of schemas.

The 30K service is well above that line and is a good candidate. The 4K service is below it, where the extra search step is overhead instead of savings, so leave it as it is. If that smaller tool set is identical on every call, prompt caching is the lever to reach for. Apply tool search to the larger service as its own change, then compare pass rate and cost per task with the previous configuration before keeping it.